**Q: What's the Claude API price for Sonnet 4.6? I also have old usage numbers from Sonnet 4 and 4.5 to compare against.**

All three models are listed at the same rates. Claude Sonnet 4.6, Claude Sonnet 4.5 and Claude Sonnet 4 are priced, in USD per million tokens (MTok), at $3 for base input and $15 for output. Writing a prompt prefix to the 5-minute prompt cache costs $3.75 / MTok, writing to the 1-hour cache costs $6 / MTok, and cache hits and refreshes cost $0.30 / MTok.

Availability differs among them. Claude Sonnet 4.5 is retired except on Amazon Bedrock (bedrock-runtime), and Claude Sonnet 4 is retired except on Claude Models on Google Cloud (Google managed).